Three vendors quote Aiko $20, $25 and $30 for the same headlamp, with delivery times counted in days. She runs operations for a small shop and cannot see how dollars and days could be added into a single ranking.

The `supplier-selection` skill from Anthropic's StockPilot workshop (repository anthropics/cwc-workshops) puts them on a common scale before any scoring happens. It min-max normalizes price and lead time across the candidate suppliers to the range [0,1], where 0 is best. Min-max normalization maps the lowest value among the candidates to 0 and the highest to 1, so Aiko's three prices become 0, 0.5 and 1. Lead times get the same treatment, with the fastest candidate at 0.

Reliability needs no such step, since it is already on [0,1]. Its direction is the reverse of the other two: for reliability, higher is better.